Oskar audits build pipelines for a furniture retailer. He notices that a review bot remembers earlier findings between runs, and asks whether a contributor's code could tamper with that memory.

Each run of the pull request review crew from anthropics/claude-quickstarts saves its report as the artifact `crew-report`, kept for 30 days. The mark, the check run `review-crew / mark`, names that run. The next run reads the report and treats it as untrusted, because the job that wrote it ran the pull request's code. It checks each file's size and each finding's name, path and patch, and it runs the earlier tests only inside the sandbox. The earlier report can add findings but never lowers how many people must approve.

With no earlier report, on a first run or when the report is older than 30 days, the crew reviews the whole pull request.